Dana runs payroll operations at a freight company that is moving its old payroll system to new code. Automated analysis produced a list of the rules that the code follows, and she wants a way to say which ones are correct before anything is rebuilt.

The code-modernization plugin for Claude Code, in the GitHub repository anthropics/claude-plugins-official, has a command for this: `modernize-review`. It asks a person to confirm or correct the business rules in `analysis/$system/BUSINESS_RULES.md` that depend on judgement, and it records each answer so that the plan and the build honor it. `$system` stands for the system's name. The command's arguments are:

```
<system> [flagged|p0|all]
```

The first argument names the system under review, such as `payroll`. The optional second argument sets the scope, meaning which rules Dana will be asked about.